**New and existing Admin API keys after the Centralized Management release**

Admin API keys were treated differently by age when Centralized Management came out of beta on December 8, 2026. A key newly created in claude.ai or in the Claude Console covered one organization only. A key that already existed kept the access it had. For keys spanning all organizations of an enrolled parent that includes a Claude Enterprise organization, the place to create them became admin.claude.com.